The bound workspace of an `org:admin` OAuth token is not a boundary on Anthropic's Admin API, the endpoints under `/v1/organizations/*` that manage an organization. On those endpoints the token is not confined to that workspace. The binding does matter for the organization webhooks endpoints, `/v1/organizations/webhooks`, which can't be used with a token bound to a workspace other than the Default Workspace.